**Which matcher to write for a given group of tools**

To run a Claude Code hook on Bash commands only, set its matcher to `"Bash"`. Covering all file operations takes `"Read|Write|Edit"`. When the target is every Model Context Protocol (MCP) tool, the regex is `"mcp__.*"`, and narrowing that to one plugin's MCP tools looks like `"mcp__plugin_asana_.*"`. These four strings appear under Common Patterns in the hook-development skill, part of Anthropic's plugin-dev toolkit.